**What happens after opening an `.mcpb` file in Claude Desktop**

Before a desktop extension finishes installing, the user gets to look over its details and permissions, fill in any required settings, and grant the permissions. It makes no difference whether the MCP Bundle (a local MCP server in an `.mcpb` archive) arrived by double-click, by drag and drop, or through **Settings > Extensions > Advanced settings > Install Extension…**. All three routes lead to Claude Desktop's installation UI, where these steps take place.